**Q: Our MCP server runs over STDIO today, and we might move it to HTTP or put a proxy between the two. Does the stateless design help us in any practical way?**

That is one of its stated goals. SEP-2575 ("Make MCP Stateless," created 2025-06-18, Final) keeps the Model Context Protocol's stateless behavior the same on STDIO and HTTP, and it names two benefits. First, developers can switch a service from one transport to another without significant changes to how their application behaves. Second, proxying between different transports becomes easier to get right. The proposal warns that without this consistency, feature gaps and division between implementations would continue, producing confusion and incompatibility. Since SEP-2575 is preserved as a historical record, plan the migration against the current MCP specification.